# Worked example: auditing read access in a launcher's sandbox for Claude Desktop

Priya administers Macs where Claude Desktop on 3P starts Code sessions through a corporate launcher, her organization's program for starting Claude Code. The launcher runs Claude Code in a `sandbox-exec` profile built on Apple's `bsd.sb` profile and `process-fork`.

**Step 1: check the read rules.** Her draft allows reading the certificate files, `/etc/hosts`, and `/Library/Application Support/ClaudeCode/`. Claude Code needs more than that, so she adds the rest of the minimum read list:

* `~/Library/Application Support/Claude-3p/local-agent-mode-sessions/`
* `~/Library/Caches/claude-hostloop-plugins/`
* `com.anthropic.claudecode.plist` under `/Library/Managed Preferences/`
* The owner and permissions of `/`, `/Library`, `/Library/Application Support`, and `/Library/Managed Preferences`

**Step 2: ask who else gets the profile's access.** Under a launcher's `sandbox-exec` profile, the commands that Claude runs have the same access as Claude Code. Priya writes down three consequences. Commands can read the certificate files that she has allowed. They can change the user's Claude Code settings in `~/.claude` and `~/.claude.json`. They can also change files that other programs keep in the user's temporary folder.

**Step 3: look past the profile.** A developer on her team uses a local MCP (Model Context Protocol) server. Users' local MCP servers are among the tools that Claude Desktop runs by itself, outside the launcher and its sandbox, so her read rules don't confine them. Setting `isLocalDevMcpEnabled` to `false` turns them off. Before she does so, she tells the team about the side effect: the same setting also stops local servers inside the sandbox.